**How to run a first preserved-thinking measurement with `drop_block_probe.py`**

Preserved thinking, on Claude API models such as Claude Fable 5.1 and Claude Haiku 5.5, binds each thinking block to the history before it, so editing earlier turns invalidates later blocks. The Python script `drop_block_probe.py` measures this by replaying captured requests, stored one conversation per file. Work through these steps in order.

1. Validate the capture. This prints the plan and sends nothing.

```text
python3 drop_block_probe.py captures/ --dry-run
```

2. Run the free pass on `/v1/messages/count_tokens`. That endpoint neither charges nor samples, and its 400 responses mark the breaks.

```text
python3 drop_block_probe.py captures/ --yes --count-tokens --mode error
```

3. Estimate the cost of the paid runs. Each replayed `/v1/messages` request is billed, so multiply the number of requests by their input size at current rates. Output stays small: the API reaches its verdict before producing any output token, which is why the probe limits `max_tokens` to 16 by default.

4. Run the `drop_block` replay, in which mismatched blocks are removed rather than rejected. For a first attempt, bound its size with `--max-requests` and `--max-conversations`.

```text
python3 drop_block_probe.py captures/ --yes --json probe.json
```

5. If you want the wording of the 400, replay with `prefix_mismatch_behavior` set to "error".

```text
python3 drop_block_probe.py captures/ --yes --mode error
```

The `--yes` flag is what authorizes traffic; leave it off and the probe shows its plan and exits. Before any sending step, confirm that your API key belongs to the organization that made the capture. A dedicated key or workspace in that organization is ideal. With another organization's key the replay is not diagnosed, and you learn nothing about your application.